Which schema edits keep a compiled grammar cached on Claude Opus 5.5? Edits confined to `description` fields do. These two versions of a property differ only in that field:

```json
{ "type": "integer", "description": "Age" }
```

```json
{ "type": "integer", "description": "Age in whole years" }
```

Switching between them has no effect on the cache. Turning `"integer"` into `"string"` is a structural change, and structural changes invalidate the grammar cache, where the Claude API holds the grammars that it compiles from structured outputs schemas. The rule covers Claude 5.5 and earlier models as well as Claude Mythos Preview.